**What carries Claude API requests in Python SDK 1.x**

Beneath every call made with version 1.x of the `anthropic` Python SDK sits an HTTP layer, and the upgrade from 0.x swapped the library that provides it. The replacement needs no new programming model, because it keeps the classes and the behaviour of the library it was forked from, `httpx`, and stays compatible at the API level. This fork is maintained, and its package and import name is `httpx2`.